**Which prompt hook fails closed on timeout**

A policy gate that lets prompts through whenever it is slow would fail open. For that reason, one kind of prompt hook is treated strictly on timeout: the prompt is blocked, a message identifies the hook and the timeout, and the session carries on. This applies to an Agent SDK callback hook on `UserPromptSubmit`. It differs from Claude Code's command, HTTP, and MCP tool hooks on the same event, where a timed-out hook still lets the prompt reach Claude unless `onFailure: "block"` is set.